Creating, reading, changing, listing and deleting an organization's plugins from Go all go through one resource in the Anthropic Go SDK, `client.Organization.Plugins`, whose methods are `New`, `Get`, `Update`, `List` and `Delete` in that order of purpose. Work on a plugin's versions, installation settings or shares moves one level down, to `Versions`, `InstallationSettings` or `Shares`. This example reads a plugin and then lists its versions through a sub-resource.

```go
var getQuery anthropic.OrganizationPluginGetParams
plugin, err := client.Organization.Plugins.Get(ctx, pluginID, getQuery)

var versionQuery anthropic.OrganizationPluginVersionListParams
versions, err := client.Organization.Plugins.Versions.List(ctx, pluginID, versionQuery)
```